**No marketing staff, barely any spare time, and year-end giving is coming. Any example of using Claude for this?**

Look at "Plan a year-end campaign with Claude" on Claude Academy, which starts from almost exactly those constraints. Its subject is an operations lead at an organization with no marketing staff who has a year-end campaign to plan, and the time available is five hours a week. The person doing the planning works in operations, so the example suits someone who has picked up the campaign alongside another job. It sits in the Claude for nonprofits collection under "See Claude for Nonprofits in action."